**Compliance API coverage of Claude Docs**

The Compliance API doesn't yet record activity that happens inside a doc in Claude Docs, the Claude feature for writing shared rich-text documents with Claude and teammates. Edits to a doc's text and comments left on it are examples of the activity that goes unrecorded there. This gap in compliance logging is one of the current limitations of Claude Docs.